**Q: Can employees push their own Claude Cowork skills and plugins into our company library? I figured approval was always required.**

That depends on an org-level setting, which you find by searching Organization settings for "Publishing". It has three values:

- **Off:** users can't submit skills or plugins to the organization's library, though owners can still add them directly.
- **Requires review:** each submission is approved under Requests before publication, by an owner or anyone whose role has Libraries set to "Can manage".
- **Open:** submissions can publish without review.

On Enterprise plans, a default applies if nobody has chosen a value. That default isn't the same for every organization, so check what yours is set to.